"Ask every time," the default mode for Claude's saved website logins, requires a passkey that you confirm with your face, fingerprint, screen lock, or phone. Claude helps you set one up the first time you save a login. Use Apple Passwords, 1Password, or Google Password Manager, and choose one that works on all your devices. A Google passkey works only in Chrome. Anthropic recommends 1Password, or Apple Passwords if you only use Apple devices. Saved logins are in beta, rolling out gradually on Pro, Max, and Ultra plans in the US.